**Q: I'd like to know whether a deployed agent sits blocked while a tool call is running or can still answer messages in the meantime. Does Terraform expose that anywhere?**

A: It does, through `async_tools` on the `anthropic_beta_deployment` data source in the Anthropic Terraform provider, which is in public beta. This read-only attribute says whether the agent can keep working and respond to messages while its tool calls run. The setting applies to each session created from the Claude Managed Agents deployment. It is not typed as a Boolean: `async_tools` is a nested attribute with two nested attributes of its own, `enabled` and `disabled`.